**Pairing recorded screenshots with step labels**

When a recorded demonstration is sent to Claude, each image is preceded by text naming its step, in the form "[Step N: description]". Steps without a screenshot contribute neither a label nor an image block. The image travels as base64 data with media type `image/jpeg`:

```python
{
    "type": "image",
    "source": {"type": "base64", "media_type": "image/jpeg", "data": step.screenshot},
}
```

Ahead of these pairs come a text block holding the user's prompt and a second text block holding the playback context, which explains the demonstration format. This ordering makes up the user message content in the playback example from Anthropic's computer use best-practices article, dated May 13, 2026.